**The new model in Claude Code 2.1.45**

On February 17, 2026, Claude Code added another model to those it supported, in release 2.1.45. Anyone tracing when a particular Sonnet version first worked in Claude Code can use that version number and date as the reference point for it. The model added in that release was Claude Sonnet 4.6.